During business hours a real-estate appraisal tool reads price charts back to back, but a lone request on Sunday night costs noticeably more. Prompt caching on Claude Managed Agents explains the gap. A session's first request reads the agent's shared system prompt and tools from the cache when another session of the same agent ran in the previous 5 minutes. The Sunday session had no such predecessor.

Anthropic's costs for the Chartography chart-reading benchmark assume the routine, cached case. A chart run on its own costs about $0.03 USD more with Claude Opus 5 or Claude Opus 5.5, and about $0.12 USD more with Claude Fable 5.1. Those costs also exclude sandbox time, which added under 1% to the August 2026 runs. For a forecast from these figures, add the extra amount to isolated charts.